**Q: Can a link take someone straight into the Claude app on their phone, or are session links only for terminals?**

Links work on phones too. A link can open the new-session page in the Claude mobile app, on both iOS and Android.

Keep this apart from Claude Code's deep links, which are URLs that start with `claude-cli://`. Claude Code registers the handler for those on macOS, Linux, and Windows, and clicking one opens Claude Code in a new terminal window on that computer. If your reader is at a desk and needs a terminal session in a repository, use the `claude-cli://` form. For a reader on an iPhone or Android device, use a link that starts a session in the Claude app.